**Q: Okay, agents are paused again after my self-hosted Claude Managed Agents database restore. Is that the whole cleanup, or did the restore roll back other things?**

There's more, because forced stops, archives, and deletes made after the backup were undone as well. Once the agents are paused again, work through these:

1. Repeat each forced stop.
2. Redo your other later changes, such as revoking keys.
3. Archive each session that ended after the backup.
4. Delete again each session that you had deleted.

This list applies whether you recorded the paused agents before the restore or could only read them afterward. Complete it before sandboxes start, with your workers and applications still stopped.